A field's label and the area where its text is entered should occupy separate, non-overlapping rectangles when the research-agent PDF skill (anthropics/claude-agent-sdk-demos repository) fills a form that has no fillable fields. Each rectangle is written as four numbers: left first, then top, then right, then bottom. A value such as `[100, 125, 280, 142]` therefore means left 100, top 125, right 280 and bottom 142. FORMS.md sets this [left, top, right, bottom] order for the `label_bounding_box` and `entry_bounding_box` values in `fields.json`.